**Q: Two things with the Zoom Video SDK on Windows. How do I stop an idle session from timing out, and why can't I find a field called autoLoadMultiStream?**

Set `sessionIdleTimeoutMins` to 0 in `ZoomVideoSDKSessionContext`, the structure passed to `joinSession`. That `unsigned int` counts minutes, defaults to 40, and treats 0 as "never timeout". As for the missing field, the Windows API reference in the partner-built Zoom plugin of Anthropic's knowledge-work-plugins repository spells the boolean for auto-loading multiple streams `autoLoadMutliStream`, with "Mutli" rather than "Multi".

```cpp
ZoomVideoSDKSessionContext context;
context.sessionIdleTimeoutMins = 0;   // never time out
context.autoLoadMutliStream = true;   // auto-load multiple streams
```